**Q: I want Claude to answer a multiple-choice question with just the letter, not a paragraph. How do I steer it and keep the output tiny?**

Two techniques are combined in a reference answer from the evaluation set of Anthropic's Claude Cookbook guide on retrieval augmented generation (RAG), published July 2, 2024. The first is pre-filling: you write the beginning of Claude's response yourself and put it in the last position of the messages list, which guides the shape of the response. The second is the `max_tokens` parameter, which keeps the response short. The reference answer gives a value of 1 as its example for a very short response. Pre-filling steers the content, and `max_tokens` controls the length. This describes the Claude API as that July 2024 guide recorded it.